**Q: If the tabular-review skill can't find a clause in a contract, it just leaves that cell empty, right?**

No. The tabular-review skill, part of the corporate-legal plugin in Anthropic's claude-for-legal repository, builds a table with one row per document and one column per data point. It tells Claude not to leave a blank where an answer is missing, and gives the reason plainly: "A blank cell hides information." Whenever Claude cannot produce a positive answer, it must choose one of three explicit states. `not_present` says the document was read and the clause is not there. `unclear` says something is there but can't be classified confidently. `needs_review` says something was found but a human must make the call.